"Basic workflows" is a Python notebook in the Agent Patterns category of the Claude Cookbook, published by Anthropic on December 19, 2024. It demonstrates three simple multi-LLM workflows, meaning arrangements in which one task is handled through several calls to a large language model. The three patterns are prompt chaining, parallelization and routing. Anthropic describes the notebook's code as sample implementations meant to demonstrate core concepts, and states that it is not production code.